Why does a simple "what did we spend in total?" question produce thousands of tokens? Dana, who maintains an expense assistant for a university department, sees exactly that. Her tool returns invoices a page at a time.

The cause is direct tool calling on the Claude API. The model has to ask for each page in turn, and it then adds up every row itself. In the Claude Cookbook's latency demo of November 2, 2026, Opus 5.5 at medium effort spent about 4,400 more output tokens summing insurance payouts this way (5,262 versus 816).

Programmatic tool calling changes who does the work. The model writes a script that runs in a code execution container, code fetches the pages, and the model reads only the total. It carries a fixed overhead for starting the container and writing the script, so it suits jobs with many calls or large results.